**`AsyncStreamResponse`, `AutoPagerAsync` and derived futures: aborting a request**

`AsyncStreamResponse` and `AutoPagerAsync` are Anthropic Java SDK types whose closing began to abort the underlying HTTP request in version 3.19.0 (2026-12-09). This applies when the object still waits for its response at the time it is closed. The release gave derived futures the same effect: canceling a future derived from the `CompletableFuture` of an asynchronous API method aborts the request in flight too. Java 9 or later is required for these behaviors.